When Claude Managed Agents sessions with memory stores fail at claim time on a self-hosted worker that drains its own queue, check what the drain loop hands to the item handler. Mounting a session's memory stores takes a credential that arrives on the work item itself, and the loop must forward it every time. That credential is the item's `secret`. Go code forwards it as `WorkSecret: item.Secret`, TypeScript as `workSecret: work.secret`, and Python as `work_secret=work.secret`.